**No way to pick up yesterday's work from the slash menu**

Farah, a data engineer, saved a Claude Code session on a remote machine and wants to continue it from an SSH remote session in Claude Desktop. She types `/`, and `/resume`, the command that lists the host's saved sessions, isn't in the menu.

Her administrator checks three things:

1. The device has the Claude Desktop version that `/resume` requires.
2. The device sends requests straight to Amazon Bedrock. If it doesn't, Farah can run `claude --resume` in a terminal on the host.
3. On a version before 18.19841.0, she is in a new session and hasn't sent a message yet.

Farah's version is older than 18.19841.0 and she had already sent a message, so she starts a new session and opens the slash menu before sending anything.